**List External Keys (Claude API)**

List External Keys is an endpoint of the Claude API, called as `GET /v1/organizations/external_keys`. It returns the external key configs that exist in the caller's organization. The path carries no organization identifier, and the scope of the listing is the organization of whoever makes the call. Its two query parameters, `limit` and `page`, are optional and control pagination.

```
GET /v1/organizations/external_keys
```